**The caller in a Programmatic Tool Calling response**

The caller shows where a call in a Claude API response came from. It matters under Programmatic Tool Calling (PTC), where Claude writes code that invokes tools in the Code Execution environment. The visualized output of the November 2025 Claude Cookbook PTC example (Python, `claude-sonnet-4-6`) displayed two values. The Server Tool Use block, which held Claude's code and had an ID starting with `srvtoolu_`, showed the caller "direct". The Tool Use blocks that the code triggered, with IDs starting with `toolu_`, showed the caller "code execution environment".